**How to evaluate an agent that builds agents: Cresta's procedure for Conductor**

Conductor is Cresta's agent for building customer experience agents, and it runs on the Claude Agent SDK. Cresta measures it on how well it builds agents. The steps follow the practice described in Anthropic's October 5, 2026 profile of the company.

1. **Define a set of build tasks.** Cresta uses four: build a new agent, write a test case for one, change an agent that already exists, and perform root cause analysis.

2. **Look past completion.** Finishing the task is not the only bar. Cresta asks four further questions:
   - *Outcome:* Did Conductor produce the requested, usable artifact?
   - *Execution path:* Did it use the appropriate tools and required context?
   - *Quality:* How does the result compare with a curated reference?
   - *Resource use:* How much time and model usage did the task require?

3. **Rerun on change.** Two events lead Cresta to repeat its evaluations: the launch of a new Claude model and an update to the Conductor framework.

4. **Hold tasks and scoring constant.** Cresta uses the same tasks and the same scoring, which shows what improved and what still needs work before anyone commits to the change.

5. **Give users the same discipline.** Conductor converts the requirements and edge cases captured during the build phases into tests inside its evaluation module, so its users can check whether their own agents perform as intended. Workflows that need to work every time can then be monitored while policies, connected systems, and conversation patterns shift.